A subtitle-translation service for film distributors mixes several Claude models and wants the API itself to retry dialogue that gets refused. Its lead engineer has to know which models can do that.

The feature is server-side fallback, in beta on the Claude API and on Claude Models on Google Cloud (Anthropic managed) with the header `server-side-fallback-2026-07-01`. Ten models support it:

- Fable: `claude-fable-5-2`, `claude-fable-5-1`, `claude-fable-5`
- Mythos: `claude-mythos-5-2`, `claude-mythos-5-1`
- Opus: `claude-opus-5-6`, `claude-opus-5-5`, `claude-opus-5`
- Sonnet: `claude-sonnet-5-6`, `claude-sonnet-5-5`

The service's short captions run on Claude Haiku 5.5, which has no fallback models. Listing any for it produces this 400 error:

```text
'{model}' does not support the `fallbacks` parameter.
```

For those Haiku 5.5 calls, the engineer removes `fallbacks` and performs the retry in the client.